**What gives a self-hosted gateway access to models**

An Anthropic API key will do, and so will a Microsoft Foundry resource or credentials for Google Cloud, Amazon Bedrock or Claude Platform on AWS. One of those five has to be in hand before deployment, since it is what the server uses to reach the provider that answers Claude Code requests. In Claude apps gateway terms this is the model upstream, and its key or cloud credential stays inside the organization's infrastructure.